A marketing director messages the company's in-house lawyer: she wants to start a project with an outside print supplier next week and asks where the paperwork with that supplier stands. The lawyer doesn't remember offhand and would rather not dig through folders to find out.

The Legal plugin for Claude, built for in-house legal teams, includes a command for this question:

```
/vendor-check
```

The `/vendor-check` command checks vendor agreement status. It is separate from `/review-contract`, which examines a contract clause by clause against the team's negotiation playbook. The lawyer's question is about status, not clause wording, so `/vendor-check` is the one that fits.

Teams can also connect document management, chat and project tracking tools to the plugin via MCP for richer context. Because licensed attorneys should review all of the plugin's outputs, the lawyer confirms the result before replying to the director.